A legacy toolchain that fails to build does not block `transform` or `reimagine`: equivalence uses recorded traces in place of dual execution, normal for code with no local runtime, so the verdict is Ready-with-gaps. Those two commands do need the target stack's build check (Check 3) green. For `assess`, `map` and `extract-rules`, stack detection and analysis tooling (Checks 1–2) must be mostly green with few missing includes; `harden` wants Check 2 plus stack-specific SAST tooling; `brief` wants only discovery artifacts, and `DELTA_CATALOG.md` for a same-stack uplift. These rules come from modernize-preflight in the code-modernization plugin.